**When an old Java SDK refuses a schema that the API allows**

A structured outputs schema may fail inside the Claude Java SDK even though the Claude API would accept it. This mismatch can arise when the SDK version is outdated, so that its local validation disagrees with the remote validation done by the API on receiving a request. For such a compatibility problem, the local check can be disabled by giving `outputConfig` a second argument, `JsonSchemaLocalValidation.NO`, which comes from `com.anthropic.core.JsonSchemaLocalValidation`.